**Q: Resume shows nothing for a criterion. Zero points?**

No. In the hiring-screener skill of Anthropic's small-business plugin, a rubric criterion with no evidence is scored as a dash. Per the skill's `rubric.md`, that criterion's weight is removed from both sides: the points earned and the weight assessed. Every criterion that does get a score has its evidence quoted.

In the skill's sample, a candidate scores 3 on commercial rooftop experience, 3 on diagnostics and 2 on direct customer contact, while work orders and controls are not evidenced and get dashes. The points are 35 + 25 + (20 × 2/3) = 73.3. The two dashes carry 20 of weight, which leaves 80 assessed, and 73.3 over 80 gives a reproducible score of 92.